**I've been scraping filenames out of `stdout` so I can download what Claude generates. There has to be a proper way.**

There is. With Claude's code execution tool, each `bash_code_execution_result` has a `content` list, with one entry per file that the command left in `$OUTPUT_DIR`. Every entry carries a `file_id`, and that ID is what you use to retrieve the file through the Files API.

`$OUTPUT_DIR` is a new, empty directory for each Bash call, and only files at its top level are captured. Files saved elsewhere stay in the container. If you depend on getting a file, prompt Claude to copy it there and list the directory in the same command, since Claude doesn't receive the `content` list:

```bash
python /tmp/make_report.py && cp /tmp/report.pdf "$OUTPUT_DIR/" && ls "$OUTPUT_DIR"
```